Two engineers at a seafood distributor disagree about upkeep for the three machines that link Claude to their catch-pricing tools. One says to renew the certificate once and copy it around, while the other says to renew it on every machine.

For a Claude Enterprise MCP (Model Context Protocol) tunnel on several Docker Compose hosts, the answer depends on who issues the server certificate.

When the setup component issues it, only the first host (the one set up first) renews it, about every 60 days. After each renewal, `data/tls.crt` and `data/tls.key` are copied to one added host at a time, given owner `65532` and mode `0600`, and loaded by creating both containers again. Transfer copies are deleted.

When the distributor issues the certificate itself, it renews the server certificate on each host.